Every Monday a brewery's operations lead uploads a refreshed batch-report folder, often rewording its one-line summary. The developer of the brewery's Claude API assistant notices that the reusable start of the prompt stops being reused right after some of those uploads, although his code is untouched.

The folder is a custom Agent Skill, and his requests reference it with `"version": "latest"` while using prompt caching. Claude receives each Skill's name and description in the system prompt. With `"latest"`, publishing a new version can invalidate the cached prefix if that version changes the Skill's description.

Pinning the version in the Messages request's `container` helps, because new uploads no longer affect the request until he changes the ID:

```python
{
    "type": "custom",
    "skill_id": "skill_01AbCdEfGhIjKlMnOpQrStUv",
    "version": "skver_01AbCdEfGhIjKlMnOpQrStUv",
}
```

He should also keep the Skills list and its order the same across requests.